**Can I type some revenue figures into Claude and have the retiring QuickBooks plugin's benchmark skill compare them with my industry?**

That falls outside the skill's stated use. The `industry-benchmark` skill in the "[Retiring] Intuit QuickBooks" plugin is to be used only when the numbers come from your connected QuickBooks account. It benchmarks your connected QuickBooks company against industry peers using your QuickBooks financial data, and its description puts the word "CONNECTED" in capitals. Figures you type in yourself don't meet that condition. Note also that this Claude marketplace connector is retiring and stops working in January 2027.